Managing who belongs to a Zoom Phone call queue involves four endpoints and three granular OAuth scopes, according to the reference in the partner-built Zoom plugin for Claude. Every one takes an `:admin` or `:master` suffix. Viewing the members (List call queue members) maps to `phone:read:list_call_queue_members`, and adding them (Add members to a call queue) maps to `phone:write:call_queue_member`. Removing one member or all of them, through Unassign a member or Unassign all members, maps to `phone:delete:call_queue_member`.